An editor's autocomplete may offer two candidates when a developer types the name of the Messages request type in a C# project that uses the Claude API. Both are real, because the Anthropic C# SDK declares the same name in a non-beta namespace and in a beta one. To choose, find the call that will take the request. For `client.Beta.Messages.*`, accept the candidate from `Anthropic.Models.Beta.Messages`; for `client.Messages.*`, accept the one from `Anthropic.Models.Messages`. The shared name is `MessageCreateParams`.

```csharp
// Passed to client.Messages.*:      Anthropic.Models.Messages.MessageCreateParams
// Passed to client.Beta.Messages.*: Anthropic.Models.Beta.Messages.MessageCreateParams
```